**Annotated session: watching `mcp-proxy` load a new certificate on Docker Compose**

This session takes place on the first host of a Claude Enterprise MCP tunnel deployed with Docker Compose, in the deployment directory. The install used to work, setup ran at 14:05, and an Owner then saw a new certificate authority (CA) under **Certificates**. The host has OpenSSL 3, and the tunnel has one added host. (On a research preview tunnel, these steps require release 3.0.0 or later.)

**14:20, verify the files.**

```bash
sudo openssl verify -no-CApath -no-CAstore -CAfile data/ca.crt data/tls.crt
```

`data/ca.crt` holds the CA and `data/tls.crt` holds the proxy's server certificate. The command prints `OK`, which permits the next step. Without `OK`, the operator would go no further and revoke nothing.

**14:21, read the proxy log.**

```bash
docker compose logs --since 1h mcp-proxy
```

The output does contain `TLS certificate reloaded`, the message that the proxy writes when it picks up a server certificate, but the line is stamped 13:40. That is earlier than the setup run, so it doesn't count. The operator runs the command again several times.

**14:23, take the fallback.** Two minutes have gone by with no reload line dated after 14:05. Rather than keep polling, the operator creates the proxy and tunnel client containers again, which is the alternative way to get the new certificate served.

**14:30, update the added host.** The operator copies the new certificate from the first host to the added host. A deployment with more added hosts needs a copy on every one. After an Owner confirms that the install's CA fingerprint matches the CA that setup added, the tool call test still waits until each added host has the new server certificate.